**I created `AnthropicGoogleCloud()` in Python without passing a project. How does it decide which Google Cloud project to use?**

The beta SDK client for Claude Models on Google Cloud (Anthropic managed) looks in three places, in order, when no project is passed:

1. The `ANTHROPIC_GOOGLE_CLOUD_PROJECT` environment variable.
2. The `GOOGLE_CLOUD_PROJECT` environment variable.
3. The project reported by Application Default Credentials, the Google mechanism that the client also uses to get its access token.

The third step has a condition: it works only when the credential type carries a project. If both variables are set, the Anthropic-specific one is used. To avoid depending on the fallback, set the first variable yourself:

```bash
export ANTHROPIC_GOOGLE_CLOUD_PROJECT="my-project-id"
```

Passing `project` when you create the client overrides both environment variables.